**Q: I keep typing "use a formal tone and write for people in my industry" at the start of each chat in my Claude project. I remember a "Use style" menu, but is there a way to set this once?**

Put it in the project instructions. These define how Claude should respond within a project: tone, expertise level, response style, desired outcomes, or extra context about what you're trying to achieve. You can ask for a more formal tone, or for answers from a specific perspective aimed at a specific industry. Once you save the instructions, they apply to every chat in that project and work alongside your user preferences. The "Use style" menu you remember has been deprecated, and Skills now do that job.